Say you want a Claude page devoted to a band you like, or one that spoofs a well-known brand. The username has to be more than the band's or brand's name alone, and a disclosure belongs in two places, the name field and the bio, because one of them isn't enough. These are Anthropic's conditions for a fan profile or parody profile, and they apply to Claude usernames and profiles, which Ultra plans have in beta.